**The approval step that vanished from onboarding**

Grace writes the onboarding guide for a company on the Team plan. One step told new developers to approve the organization's settings when Claude Code asked. A recent hire reported that no such question appeared and wondered whether the settings had applied at all.

The step was out of date. Server-managed settings are the organization's settings that Claude Code fetches from a server. Claude Code 2.1.316 (October 31, 2026) changed them for Team and Enterprise logins: settings fetched from Anthropic's API began to apply without an approval prompt. The same change made Claude Code refuse a stored copy of the settings that doesn't verify.

Grace removes the approval step for developers on 2.1.316 or later. She adds two notes: the change covered Team and Enterprise logins with settings from Anthropic's API, and an unverifiable stored copy is refused.